**Spreadsheets, slides and documents without writing a skill**

An agent on Claude Managed Agents (beta) that handles Excel, PowerPoint, Word or PDF files can use expertise that Anthropic has already packaged. These are the pre-built Anthropic skills, named `xlsx`, `pptx`, `docx` and `pdf`. The name serves as the reference, as in this TypeScript fragment of an agent definition:

```ts
skills: [
  { type: "anthropic", skill_id: "pptx" },
],
```